**Q: `cdk deploy` keeps failing on the re:Invent 2025 long-horizon coding agent demo. What should I check?**

Four checks appear in the infrastructure README of anthropics/riv2025-long-horizon-coding-agent-demo, an archived repository whose issues will not be reviewed. Check the AWS CDK bootstrap with `cdk bootstrap`. Verify your AWS credentials with `aws sts get-caller-identity`. Confirm that `cdk --version` reports 2.115.0 or later. Finally, clear the CDK cache by deleting the `cdk.out` directory, and then synthesize the CloudFormation template again with `cdk synth`. In the README's order, the commands are:

```bash
cdk bootstrap
aws sts get-caller-identity
cdk --version  # Should be 2.115.0+
rm -rf cdk.out
cdk synth
```